**Q: Can I talk to Claude Code instead of typing? I switch between the terminal, the desktop app and my iPhone.**

You can dictate prompts in each of those places, and the method depends on where you are. In the Claude Code CLI, run `/voice` and then hold the space bar. On Desktop, press the voice button, which has a microphone icon. On iOS, enable dictation in your system settings. On a Mac, you can also hit fn twice to use macOS system dictation in any terminal.

Claude Code's voice capability is off by default and may be disabled by your organization's policy. If `/voice` returns "not available," your admin has likely not enabled it for your workspace.